In a Python tool that gathers conference speaker bios, off-limits addresses currently produce a blank page, and Claude is never told why. The developer wants the visit stopped and a reason delivered.

A URL policy for the browser toolset (beta, Python SDK) does both. Returning nothing allows the URL. Raising `ToolError` refuses it: `navigate` doesn't run, and Claude reads the error's message. In TypeScript the policy throws the error.

```python
from anthropic.tools import ToolError
from anthropic.tools.browser import BetaURLContext


def url_policy(context: BetaURLContext, url: str) -> None:
    if not is_allowed(url):
        raise ToolError(f"blocked: {url} is not on an allowed host")


browser = MyBrowser(backend, url_policy=url_policy)
```

Here `is_allowed` is the developer's own function that returns true for permitted URLs. `MyBrowser` is their subclass of `BetaAbstractBrowserToolset20260801`, and `backend` is their object that operates the browser. The policy sees only the URL in each `navigate` call and isn't a network control.